Roughly 50 to 120 residues is the declared size of the candidate miniprotein binders in one use case template published by Anthropic. They come from backbone-generation and sequence-design tools that the model runs after it has studied experimental structures of a target domain and proposed a binding site, giving its rationale. Public Protein Data Bank entries and UniProt records feed this work first, with the organisation's unpublished structures of the same kinds of target added later. The template is the Binder Gauntlet statement in the anthropics/life-sciences repository.